"Can't tell" is the result to expect when short Claude API prompts are timed with and without the history upload, because little is being removed. Things change once a conversation has piled up a long prompt, carries large payloads, or travels over a slow uplink. Those are the conditions in which a message thread, which lets later calls send only their new messages, has something substantial to save.